The Turbooffice plugin for Claude has tools that both read and change a user's real estate deals in TurboOffice. Those tools can also email the user's clients and teammates. Four actions are held until the user approves them: sending paper for signatures, voiding paper that is out for signatures, ending an offer, and recording a contract.